**What does the payload look like for sending a prompt to a Managed Agents session I created earlier? I'm on the Python SDK and guessed I could pass a plain string.**

The prompt travels as an event. Call `client.beta.sessions.events.send` with the session ID first, then an `events` list. A `user.message` event has a `content` list, and your text goes inside it as a text block:

```python
client.beta.sessions.events.send(
    session.id,
    events=[
        {
            "type": "user.message",
            "content": [
                {"type": "text", "text": "List the files in the working directory."}
            ],
        },
    ],
)
```

This user event starts work in a session created without `initial_events`. Claude Managed Agents is in beta, and on Amazon Bedrock most session samples need changes. The Session event stream guide covers streaming the agent's responses.